A contractor new to a logistics company's infrastructure code is asked to read a stored text document through Terraform. Before writing anything, he wants to know the one value he cannot leave out and which settings are his choice.

In the Anthropic Terraform provider (public beta), the `anthropic_beta_bedrock_memory` data source represents a memory, a text document at a path inside a memory store. Its only required argument is `memory_store_id`, a String holding the ID of the memory store that contains the memory. That ID has the form `memstore_...`.

Four arguments are optional: `betas`, `find_one_by`, `memory_id` and `view`. He starts with the store ID and adds two of the optional arguments:

```hcl
data "anthropic_beta_bedrock_memory" "routes" {
  memory_store_id = "memstore_..."
  memory_id       = "mem_..."
  view            = "full"
}
```